**The life of a Claude API request, from input to result**

A museum is generating descriptions for its collection from photographs and PDF catalogs. Its requests pass through four stages.

*Preparing the input.* Images and PDFs are both valid input to the Claude API, within limits. For the photographs, the Vision documentation specifies supported formats and size limits and covers resolution and token cost. For the catalogs, PDF Support sets out the handling capabilities and the limits.

*Sending.* A curator testing one object uses the Create a Message endpoint. For the whole collection the museum uses the batch API, whose endpoints and request format are described at `https://platform.claude.com/docs/en/build-with-claude/batch-processing.md`.

*Collecting the result.* Batch results are obtained by polling, which means the application checks back repeatedly, so the museum's job needs a polling step. For Create a Message, the endpoint reference defines the response fields, the stop reasons and, for streamed calls, the event types. The response's `usage` object is where cache token counts and thinking token counts appear, and the museum logs it for each test call.

*Handling failure.* When a call returns an HTTP error, the page at `https://platform.claude.com/docs/en/api/errors.md` gives the meaning of the code and guidance on retrying. Rate limits are a separate lookup at `https://platform.claude.com/docs/en/api/rate-limits.md`, where the current values are organized by tier and by model. The museum reads the entry that matches its tier and the model it chose.